**`401` and `403` from a Claude Desktop bootstrap server**

A `401` or `403` from a bootstrap server, the endpoint an organization hosts to return per-user configuration, makes Claude Desktop discard its cached token and prompt the user to sign in again. Background refreshes are handled more gently: a `401` there keeps the running configuration. What follows depends on the sign-in. If it also serves inference, the app treats the `401` as an ended session and asks for a new sign-in. If it doesn't, the app retries at the next check with no prompt.